**`errored` with a `null` `reason`, and `content_scan: null`**

A `null` `reason` on an `errored` Plugins API content scan means that a compliance configuration prevented the scan; customer-managed encryption keys and zero data retention are examples. No new scan can run while that configuration remains. The step to take is storing a new plugin version, which is not scanned and reads `content_scan: null`. After the configuration is gone, get a new scan.